An accepted token in the authorization log, with its subject mapped to the expected principal, is the evidence that a Claude Tag gateway works from end to end. To produce that log line, someone opens a fresh thread in a channel belonging to the gateway's scope and asks @Claude to call `GET /list-services` on the gateway address and report what comes back. The failure cases (expired tokens and wrong audiences, issuers or signatures) are left to the test suite. This procedure is the one given in the README of the Claude Tag gateway sample.